# Decision Guide: No Events or No Card in a Zoom Chat Integration

Some failures in a Zoom integration appear as something missing. This guide covers two of them, following the error-codes reference in the team-chat skill of the Zoom plugin. That plugin, a partner-built Claude plugin found in the GitHub repository anthropics/knowledge-work-plugins, exists for planning, building and debugging Zoom integrations. Its reference has three headings, Auth Errors, Webhook Errors and Message Rendering Issues, and the last two apply here.

**If the app is receiving no events, treat it as a webhook error.** A webhook delivers events to an endpoint, the address where the app listens. The reference gives three common causes, which translate into three questions:

1. Can the endpoint be reached publicly? An endpoint that cannot is a common reason for silence.
2. Is verification passing? Failing verification is the second listed cause.
3. Is the event subscription the right one, and does it belong to the right app and account? The reference groups the wrong subscription and the wrong app or account together as its third cause.

**If a card is not rendering, treat it as a message rendering issue.** A card is a structured message made of components and defined by a JSON payload. Two common causes are listed, giving two questions:

1. Is the JSON payload valid? Invalid JSON commonly stops a card from rendering.
2. Is every component type supported? Unsupported component types are the other listed cause.

The two lists point at different places. For missing events, the checks concern the endpoint, verification and the subscription, app or account. For a card that fails to appear, both checks concern the content of the card itself.